Halfway through an exercise, a workshop attendee cannot get one of her API routes working and wants to see how the finished version differs from hers. Anthropic's Deal Desk workshop, a Claude Managed Agents sample in `anthropics/cwc-workshops`, ships two folders for this. `starter/` is the app she builds: its UI, event reducer and provisioning are already done, while its API route handlers are stubbed with TODOs. `solution/` is the finished reference. The two are identical Next.js apps, and the only difference is whether the route handlers in `app/api/` are filled in. A diff of those directories therefore shows how her handlers differ from the reference, and she can run it at any time:

```bash
diff -ru starter/app/api solution/app/api
```